A freelance developer's desktop app sends a new-style request to an unknown MCP server and gets `400 Bad Request`. She now reads the response body but doesn't know which branch to take.

For a client that supports both modern and legacy versions, the Model Context Protocol (MCP) Streamable HTTP transport, revision 2026-07-28, gives two outcomes:

- **The body holds a recognized modern JSON-RPC error.** The server speaks a modern, per-request-metadata version of MCP. The client doesn't fall back. It retries with the versions the server advertised in `supported`, or it corrects the request.
- **The body is empty, or isn't a recognized modern JSON-RPC error.** The client falls back to the `initialize` handshake and uses the legacy version for subsequent requests.

A `-32020` (`HeaderMismatch`) error, for instance, tells her app to fix its headers and try again.